One credential file has two paths in a Docker Compose deployment of self-hosted Claude Managed Agents. On the host it is `./gcp-key.json`, stored next to `docker-compose.yml`. In the container it is `/etc/cma-server/gcp-key.json`, and this second path is the one to write in `.env` for the variable, or in the setting that names the file. A mount line connects the two, with the container path after the first colon:

```yaml
- ./gcp-key.json:/etc/cma-server/gcp-key.json:ro
```

That line belongs in the `x-server-mounts` list of `docker-compose.yml`.